A coding bootcamp instructor named Marcus is about to show the Claude Console on a classroom projector. The dark background that he likes on his laptop looks washed out on the wall, and students in the back row cannot read the text. Class starts in two minutes, so he needs the exact steps for making the interface lighter.

What Marcus needs to change is the Claude Console color mode, and it takes three steps:

1. Log in to the Console account.
2. Go to platform.claude.com/settings/general.
3. Under Appearance, select System, Light, or Dark.

For the projector, Marcus selects Light. Once the lesson is over, he can follow the same three steps and select Dark again for working alone on his laptop.